**How can I tell advisor-side caching is working?**

*Enabled `caching` on my advisor tool. The first advisor call shows zero cache reads. Misconfigured?*

Zero on the first call is normal. In the Claude API's beta advisor tool, the prompt for advisor call N equals the prompt for call N-1 plus one new segment at the end, so the prefix stays stable. When `caching` is set on the tool definition, every advisor call writes a cache entry. The following call reads up to that entry and pays just for the delta.

To verify, open `usage.iterations` and find the entries with `type: "advisor_message"`. From the second one onward, `cache_read_input_tokens` should be non-zero.